**I have both an API key and AWS credentials. Which one does Claude Code use on Claude Platform on AWS?**

*I set `ANTHROPIC_AWS_API_KEY` months ago, later moved to SSO, and now get 403s. I thought the fresh SSO login would win.*

The key wins. Whenever `ANTHROPIC_AWS_API_KEY` is set, it takes precedence over SigV4, the signing method that uses your AWS credentials, so your SSO session is being ignored.

You have two ways forward. To keep using the key, make sure the principal that uses it also has the `aws-external-anthropic:CallWithBearerToken` action, and if the key has gone stale, regenerate it in the AWS Console under **Claude Platform on AWS → API keys**. To use SSO, remove the variable so that Claude Code falls back to your AWS credentials:

```bash
unset ANTHROPIC_AWS_API_KEY
```